**`403` means the caller doesn't fit the app named in the request**

`403` is the refusal that Linked billing's status check and unlink endpoint give to the wrong caller. Each request names an app by its client ID in `oauth_app_id`, and the one accepted caller is that app's operator service account. The correct account is refused with `403` as well when the token it presents is limited to one session. The rule is identical for `GET /v1/user_profiles/{id}` and `POST /v1/user_profiles/{id}/unlink`. These calls are part of Claude Platform OAuth, a Beta Service that can change.